Video Creation Skills, a plugin in the Claude plugin marketplace, covers five kinds of video according to its listing. They are concept explainers, product demos, tutorials, launch clips and 9:16 reels. The figure 9:16 is an aspect ratio that describes a vertical frame, taller than it is wide. Claude makes these videos branded and narrated, with word-synced captions.